Translating a scheduled deployment for Claude Managed Agents (beta) from curl to Python requires no renaming. The curl version posts JSON to `https://api.anthropic.com/v1/deployments` with the headers `x-api-key`, `anthropic-version: 2026-10-21`, `anthropic-beta: managed-agents-2026-04-01` and `content-type: application/json`. Its six body keys become keyword arguments with identical names, and the SDK sets the beta header automatically. The method that receives them is `client.beta.deployments.create`.

```python
deployment = client.beta.deployments.create(
    name="Monday ticket cleanup",
    agent=agent.id,
    environment_id=environment.id,
    async_tools={"type": "enabled"},
    initial_events=[
        {
            "type": "user.message",
            "content": [{"type": "text", "text": "Close resolved tickets."}],
        },
    ],
    schedule={
        "type": "cron",
        "expression": "0 9 * * 1",
        "timezone": "America/New_York",
    },
)
```